Sending tool outputs back to Claude takes more than the outputs alone. Say a user asked about stock levels, Claude requested an inventory tool that the application runs, and the application now has the count. The next Claude API request repeats the messages that were originally sent, includes the assistant response in which Claude requested the tool, and adds a new user message. That user message is where the count goes, formatted as a `tool_result` block.